**Leaving margin when requesting short advice**

Request about 80 percent of the length you can actually accept: for example, ask for under 80 words when 100 words is the real ceiling. The margin exists because a word count written in a prompt is a request and not an enforced bound, so the response can run past it. The rule of thumb applies to prompt-based limits on the advisor model, which gives guidance to the executor model in Claude Platform's beta advisor tool, type `advisor_20260301`.